**Deciding whether to look at Doppel**

Doppel is a social engineering defense platform powered by Claude. An organization weighing it can compare its own needs with what Doppel's Claude Marketplace listing claims.

*Is the problem social engineering?* Doppel is described as an agentic platform for Social Engineering Defense. Its scope is multi-channel phishing, impersonation, and fraud, and the parties it protects are people, AI agents, and brands.

*Is the priority to act against the attacker?* The relevant part is Digital Risk Protection. According to the listing, it lets a customer see attacks while they are forming, map the attacker's infrastructure across channels, and dismantle that infrastructure at the source.

*Is the priority to prepare those being targeted?* Human Risk Management addresses this need. Despite the word "human" in its name, the listing says it covers AI agents and workflows as well as people, hardening all three by converting threats into red-team simulations, training, and risk modeling. An organization whose AI agents are targeted along with its staff falls within that description.

*How would the purchase be made?* Doppel is sold through Claude Marketplace. A customer that has an Anthropic commitment can put a portion of it toward the purchase, on the condition that the customer is eligible. The listing directs prospective buyers to contact the team to find the right path for their organization.